# Code review: Python agent moved from Claude Opus 5 to Claude Fable 5.2

The pull request changes the model ID for Messages API calls and leaves these fragments in place. Here `response` is the API response.

```python
model = "claude-fable-5-2"
thinking = {"type": "disabled"}

answer = response.content[0].text
kept = [b for b in response.content if b.type != "thinking"]  # history for next turn
shown = [b.text for b in response.content if b.type == "text"]  # UI narration
```

**`thinking`: blocking.** Claude Fable 5.2 answers `thinking: {type: "disabled"}` with a 400 error at any effort level, because adaptive thinking can't be turned off. Please remove it. If the goal was to save tokens, lower the effort level. Our `max_tokens` value was chosen with thinking disabled and now has to cover thinking plus response text, so revisit it too.

**`answer`: blocking.** `thinking` blocks come first on Claude Fable 5.2, so position 0 is no longer a safe place to find the reply. Select by `type`:

```python
answer = "".join(b.text for b in response.content if b.type == "text")
```

**`kept`: blocking.** This filter strips thinking from the history. Claude Fable 5.2's `thinking` blocks should go back on every turn exactly as received, even the empty ones, and our tool loop should send them with the tool results.

```python
kept = response.content
```

**`shown`: needs a change.** Claude Opus 5 returned the narration between tool calls as `text` blocks. Claude Fable 5.2 returns it as progress-update `thinking` blocks, at most one before each tool call, so this list misses it. Set `thinking.display` to `"updates"` (beta) to get the updates while reasoning stays hidden, or to `"summarized"` to get both. Then render the `thinking` blocks that aren't empty.